`lesson.json` is the content of a lesson in Anthropic's `k12-lesson-plan-creation` skill (GitHub repository anthropics/k12-teacher-skills). The skill's file `rendering/claude-artifact.md` says that everything in a `lesson.json` document goes into its Claude Doc or onto its Design pages, and that shared wording is used word for word. The blocks in `lesson.json` say what a thing is, not how it looks. An answer box, for example, just means room to write, so Claude is told to design each block in whatever way serves the page.